**We're adding programmatic tool calling to an app that already returns tool results. What changes in the follow-up request?**

Programmatic tool calling on the Claude API lets code running in the `code_execution` tool call your client tools. The user message you send back is unchanged: only `tool_result` blocks, one for each `tool_use` block in the response. The addition is the `id` from the response's `container` field, which you pass back in the same request.

Your loop needs an adjustment too. The `code_execution` block's own result block arrives only once the code completes, and that can take more than one round of tool results. Keep answering `tool_use` blocks as they come, and don't treat a missing execution result after the first round as a failure.